**Retrospective: the weekly digest agent we had to create twice**

*Background.* We use Claude Platform on AWS and wanted a Claude Managed Agents agent to produce a weekly digest through a scheduled deployment, which starts sessions on a cron schedule. The feature is in beta there, with beta header `managed-agents-2026-04-01`.

*What happened.* We built the agent weeks before anyone thought about scheduling it. Our first attempt to create the deployment returned a 400 error.

*Cause.* On this platform, each run creates its session as an IAM role in our own AWS account. The agent names that role in `execution_identity`, and ours had no such field.

*Why we could not patch it.* The role can be set only when the agent is created, and not in the Claude Console. For an agent with no role, the remedy is another agent that has one.

*Repair.* We prepared a role in the same AWS account and created a second agent with `execution_identity` in this shape, using our own ARN:

```json
{"type": "aws_role", "role_arn": "arn:aws:iam::123456789012:role/example-role"}
```

Three grants had to be in place:

1. The role's trust policy allows the service principal `aws-external-anthropic.amazonaws.com` to call `sts:AssumeRole` and `sts:SetSourceIdentity`.
2. The role's permissions allow `aws-external-anthropic:CreateSession`, `sts:GetWebIdentityToken` and `sts:TagGetWebIdentityToken`.
3. The IAM principal that sets the role on the agent has `iam:PassRole` on that role. No managed policy grants it, so we added it ourselves.

*Process change.* Our agent template for Claude Platform on AWS now asks whether the agent will ever be scheduled, and includes `execution_identity` when the answer is yes.